Amazon Bedrock users of Claude were touched by a pricing change and a feature change within two months of each other in 2025. On November 21, one feature became available there without any beta header: search result content blocks. Earlier, on September 29, a change reached both Bedrock and Vertex AI while leaving Claude API pricing as it was. That earlier change was global endpoint pricing.